**A blocked site still turns up in a gardening assistant**

Gardeners complained that one content farm gave poor planting advice, so the developer of a plant care assistant blocked it by copying `www.example.com` from the browser's address bar. Pages from `example.com` kept appearing in the agent's search results.

The cause is how Claude Managed Agents (beta header `managed-agents-2026-04-01`) reads domain lists for `web_search` and `web_fetch`. A leading `www.` gets no special treatment: it is a subdomain like any other. An entry covers its own host and that host's subdomains, so `www.example.com` does not reach up to `example.com`. Listing the bare domain covers both forms.

The fixed `configs` entries in the Python SDK block the site on each tool, since each tool has its own list:

```python
[
    {"name": "web_search", "blocked_domains": ["example.com"]},
    {"name": "web_fetch", "blocked_domains": ["example.com"]},
]
```

The same matching applies to `allowed_domains`.